Key ownership decides the outcome of some Claude API calls from a `limited` networking cloud sandbox in Claude Managed Agents (beta) and makes no difference for others. An example where ownership matters is reading a session: the organization running the session can use its key unaffected, while a different Claude organization's key fails. An example that fails with either kind of key is the call to delete a memory store.